**Scopes for custom command files (Claude Agent SDK)**

Custom command files are flat Markdown files whose names become `/<name>` commands. The Claude Agent SDK loads them from two directories: `.claude/commands/` and `~/.claude/commands/`. These correspond to the same two scopes that the SDK uses for skills, the project scope and the personal scope, where skills live in `.claude/skills/` and `~/.claude/skills/` respectively.